**I'm an Owner, and a design system we moved from claude.ai/design isn't shared with the whole organization. I didn't make it. Can I still share it?**

Yes, with one step first. An Owner or Primary Owner can share a design system that didn't end up shared with everyone after its move from standalone Claude Design to Claude. Because you didn't create this one, your Owner role alone isn't enough: its creator must first invite you in the Share dialog at the highest access level. Once that invitation is in place, you can share the design system with everyone.